To have Claude search an RPG Maker project for bugs and then explain, bug by bug, how the fix is made in the editor, a user of oasis-b's Living World Kit Lite for RPG Maker plugin has a dedicated slash command. The plugin's listing in the Claude marketplace names that command `/bug-hunt`.